Six engineers at a solar-installation company share one secret string to reach their self-hosted Claude Managed Agents server, which runs roof-assessment agents. That string is the server API key, an administrator credential. The team wants each engineer to work from the command line as themselves.

Terminal login, part of single sign-on, provides this. Developers authenticate through the company's OpenID Connect (OIDC) identity provider and then use the `ant` CLI under their own identity. The work has four steps, split between two parties:

1. The administrator registers an application in the identity provider.
2. The administrator adds that application to the issuer entry, the provider's block under `auth.issuers` in the server's settings file.
3. Each developer logs in with `./cma-server-admin login`.
4. Each developer points `ant` at the server by setting `ANTHROPIC_BASE_URL`.

Access to self-hosted Claude Managed Agents is requested through the Anthropic account team.